Owen, a financial analyst, found that chats he had moved to a new laptop lacked their spreadsheets, so he ran another import and nothing changed. In Claude Desktop on third-party (3P), a later import doesn't add files to a session (a chat or task) that is already on the device.

When an earlier export left out attached files or output files, which versions before 6.6395.0 can do, the sequence is to make a new export on the old device, delete the sessions that lack files on the new device, and import the new file. The sessions come back with their files. Deleting a session also deletes anything added since the import.

These steps apply only when the export dropped the files. If the new laptop had little free disk space during the import, Owen frees space and imports the same file again instead.